Two to four weeks is the typical length of the review period once an app has been submitted to the Zoom App Marketplace. The figure is given as typical ("2-4 weeks typically"), and the steps of fixing any issues found and receiving approval come after it. This estimate is from the Marketplace Publishing & ISV Guide, a document in the partner-built Zoom plugin for Claude in Anthropic's knowledge-work-plugins repository.